The nightly test for a crossword-hint service passes on some runs and fails on others. It asserts that every streamed reply from Claude Opus 5.6 has two parts, reasoning first and the hint second, and some replies contain only the hint.

Those replies are valid. The service calls the Claude Messages API with adaptive thinking (`"type": "adaptive"` in the `thinking` parameter), and in that mode Claude determines whether to think. A stream can therefore arrive with a thinking block, the content block for Claude's reasoning, or without one.

The order is what the test can check. Whenever a thinking block is present, it streams ahead of the text. A sound test reads the block `type` in each `content_block_start` event, accepts a stream that has no `thinking` block, and fails only if a `thinking` block comes after the text.